**Plan mode in Claude Code: when and how to turn it on**

Plan mode is a mode of Claude Code, Anthropic's coding agent, meant for changes that span multiple files when the developer wants to review the full scope before any edit is made. To enter it, press **Shift+Tab** until the mode indicator shows "plan." With the mode active, the developer gives the request, for example:

```
> refactor the auth module to use the new session store instead of SessionCache
```